# Decision guide: Security Guidance, branch protection, or both

An admin whose team asks Claude to write code from Slack through Claude Tag has two separate controls to consider. One gives feedback on the code, and the other gates what merges.

| The team's need | What to use | Where it is set |
| :- | :- | :- |
| Have Claude's own code checked for vulnerabilities such as hardcoded secrets, injection, and cross-site scripting | Anthropic's **Security Guidance** plugin | Claude Tag admin settings |
| Require a review before code merges | Branch protection and required checks | The repository |
| Get flagged problems and a merge requirement | Both | Both places |

**Choose Security Guidance for findings and suggested fixes.** A plugin is a packaged set of skills, and this one has Claude review what it writes. Nothing is reviewed until an admin turns it on, because the default is off. Two places accept it:

- The **Skills and plugins** tab under **Claude's access**, in **Organization settings > Claude Tag**. A plugin added here applies to all of Slack and can be limited afterward with **Assign access** on the plugin's page.
- A bundle's page, by clicking **Add** under **What's in it** and choosing **Plugin**. The plugin then applies wherever that bundle applies.

Either way, new threads in the covered channels pick it up. Threads already running keep the plugins they started with.

**Choose branch protection and required checks for enforcement.** Security Guidance flags a problem without blocking the commit or the push that contains it. A team whose rule is that nothing merges unreviewed cannot meet that rule with the plugin alone and needs the repository's own controls.